Asked which apps drew the most crash complaints this week, a review analysis tool pulls pages of store reviews for every title a studio publishes. All that text lands in the conversation, though the answer is a ranked list of five names. The developer would like the raw reviews counted somewhere Claude doesn't have to read them.

Programmatic tool calling in the Claude API works that way. Claude writes a script that runs in the code execution container and calls the review tool from there. Individual tool results return to the running code and do not enter Claude's context. The script handles them with ordinary control flow, for example looping over titles, keeping the reviews that mention crashes and tallying them.

Claude receives only the script's final output. Anything Claude should quote in its reply, such as a sample complaint per app, has to be part of that output.